**Portability in Claude skills**

Portability is a core design principle of Claude skills, the instruction folders built around a `SKILL.md` file. According to Anthropic's "Complete Guide to Building Skills for Claude", skills work identically across Claude.ai, Claude Code and the API. A skill created once runs on all of these surfaces without modification, on one condition: the environment must support any dependencies the skill requires.